A startup founder is waiting for sign-off on a design review. Last month a reviewer wrote "looks interesting, a few thoughts", half the team took that as a yes, and the real approval never came.

He now wants Claude Tag to chase the review in Slack, nudging when it stalls and posting when the state changes. The prompt should define what "done" includes, so the follow-up has a clear finish line. One sentence at the end is enough:

```text
Done means approved, not just commented on.
```

He adds that line to his `@Claude` message after the instruction to post when an approval lands. The same habit applies when Claude Tag follows a contract with legal or a pull request waiting on a reviewer.